"The AI-native SDLC playbook" is a course on Claude Academy, placed in the group titled "Learn the products". It is made up of 14 lessons and has a listed duration of 1.5 hr. Unlike "Claude Code in action" in the same group, which has 1 quiz and a completion badge, the playbook course is listed with neither.